An operator of a self-hosted Claude Managed Agents server who wants to limit reading through `web_search` and `web_fetch` chooses between an allowlist and a blocklist, as the two can't be combined. Confining agents to chosen domains, subdomains included, calls for `web_tools.allowed_domains`. Shutting every agent out of particular domains calls for `web_tools.blocked_domains`. To bound how many tokens of a single fetched page `web_fetch` passes to the model, give a value to `web_tools.max_content_tokens`, which is unset by default.